Tomás, a sales lead, remembers a client raising a pricing objection on a call sometime this spring. He asks Claude to find it with a long, detailed description and a one-week date range, and nothing useful comes back.

He is using semantic search on the Zoom MCP server through the partner-built Zoom plugin for Claude. The plugin's troubleshooting guide lists four common causes of unhelpful results: Zoom's AI Companion features were not enabled for those meetings, the query is too narrow, the date window is too narrow, or the meeting is easier to locate through the `recordings_list` tool.

The guide's fixes are to enable Smart Recording and Meeting Summary, widen the `from` and `to` dates, try shorter search terms, and fall back to `recordings_list`. Tomás can start by shortening his description and stretching the dates across the spring.